The RailCore connector gives Claude users four kinds of planning information for Indian Railways journeys. It provides a train's timetable and that train's food halts. It also lists the stations near a place, and it indicates how busy trains look around a date. All four are answered in the Claude conversation.